Picture two data sets about the same Claude Code or Cowork user: one streamed event by event into your own telemetry system, the other fetched from Anthropic afterward as retained records. They can be brought together in a join. The streamed set consists of OpenTelemetry (OTEL) events, the fetched set comes from the Compliance API, and what links them is that both share identifiers for the organization and for the user.